`rbac_role_unassigned` is an activity type returned by the Claude Compliance API endpoint `GET /v1/compliance/activities`. It records that an admin unassigned an RBAC (role-based access control) custom role from a principal, meaning the party that had been assigned the role. Three string fields describe the event: `principal_id` and `principal_type` describe the principal, and `role_id` identifies the custom role.

```
GET /v1/compliance/activities?activity_types[]=rbac_role_unassigned
```